An AI tool handed a debate coach a confident quotation that turned out not to exist. A week later it seemed unaware of a recent event. She wants to understand why both things happened before she relies on it again.

The Claude Academy course "AI Fluency for pK–12 educators" covers these problems. It teaches learners to recognize the capabilities and limitations of generative AI, including hallucinations and knowledge cutoffs, the terms that match her invented quotation and her missing recent event. The single lesson in "How AI works" builds a working mental model of what today's AI can and can't do reliably. In it she explores hands-on with an interactive next-token simulator, so that she understands why those limits matter for how she puts AI to work in teaching practice.